**Showing Claude both incoming and outgoing edges of a node**

Edges in the Claude Cookbook's knowledge graph are directed, so an entity can appear at either end of a relation. To give Claude the whole neighborhood when it writes a profile, the Python notebook lists edges that leave the entity and edges that arrive at it, one text line each, with the predicate written inside an arrow. NetworkX supplies them through `G.out_edges` and `G.in_edges` on the graph `G`, each called with `data=True` to expose the predicate. This formatting happens inside `summarize_entity(name)`.

```python
outgoing = "\n".join(
    f"- {name} --{d['predicate']}--> {tgt}" for _, tgt, d in G.out_edges(name, data=True)
)
incoming = "\n".join(
    f"- {src} --{d['predicate']}--> {name}" for src, _, d in G.in_edges(name, data=True)
)
relations = outgoing + "\n" + incoming
```